A network engineer wants to know which intranet addresses leave the laptop for screening when Claude browses internal wikis. His company has both `wiki.acme.corp` and `wiki.example.com`.

For the built-in browser in Claude Desktop on third-party (3P), version 20.24353.0 or later, the rules of the site safety check answer this. That check compares addresses with Anthropic's site safety list. An address isn't sent when the name has no public domain, as with `wiki.acme.corp`, or when the device finds the site only at private IP addresses. An internal site under a public domain, like `wiki.example.com`, is different. Its address is sent if the name has a public IP address, or if the device can't look the name up. That lookup can fail when the VPN is off or when only the company's proxy knows the name.